The Claude Tag guide for startups (Anthropic, November 13, 2026) lists six headline results from the startups it interviewed about using Claude in Slack. They are 21 minutes from Slack mention to open PR (pull request), 134 pull requests merged from Slack threads, and 5 minutes for a daily end-of-shift update that used to take 1 hour. The remaining three are under 1 hour from client ask to no-code solution, 2 days from Slack question to production, and recurring reporting prep reduced from days to hours.